**I'm drawing a sequence diagram for sign-up with Claude from a connector and I keep losing track of who calls whom. Can someone lay it out?**

Draw two requests, with the second nested inside the first.

The outer one is Claude's request. It arrives at your authorization server and asks for access to the person's account with you.

The inner one is your sign-in request. You send it to `auth.claude.com` to ask who the person is, and the person approves it on Claude's approval page.

So the two requests are separate, travel in opposite directions and ask different questions: Claude wants access to an account on your side, and you want the person's identity from Claude. Signing in with Claude is a beta feature, so its endpoints and behavior can change.